A 32% cheaper coding attempt, in exchange for roughly 4 percentage points of pass rate (95% interval 1.3 to 7.1), is about what Claude Opus 5.5 would deliver by mixing `low` and `medium` effort with no helpers. Anthropic got that same trade on an internal coding benchmark on Claude Managed Agents by keeping Claude Opus 5.5 at `medium`, writing a short delegation prompt, and giving it cheaper subagents. Because delegation did no better, check reduced effort before adding those helpers, which were Claude Haiku 5.5 subagents.